**Q: We already manage Claude Code through MDM and `managed-settings.json`. I just want to add one small Claude apps gateway policy for `CLAUDE_STREAM_IDLE_TIMEOUT_MS`. It'll simply layer on top of what we have, won't it?**

Not by default. The first Claude apps gateway policy that delivers settings turns off most MDM (mobile device management) and `managed-settings.json` settings. That holds even when your only reason for the policy is to raise the stream idle timeout.

Before you add such a policy to `gateway.yaml`, check how Claude Code combines managed sources, so you know what happens to your existing settings. The warning concerns the first settings-delivering policy. If your gateway already has policies that deliver Claude Code settings, add the `env` entry to those.